An admin screen for a school-bus routing tool needs a dropdown of models. The district runs the tool on Microsoft Foundry (hosted on Azure), and the developer wants to offer only models that can reconsider a route after a traffic lookup returns and before the next call goes out.

The dropdown should follow the support list for interleaved thinking, Claude's reasoning between tool calls. On Microsoft Foundry (hosted on Azure), that list for the Messages API has eight models. Seven are Available:

- Claude Opus 5.5, Claude Opus 5 and Claude Opus 4.8
- Claude Sonnet 5.6, Claude Sonnet 5.5 and Claude Sonnet 5
- Claude Haiku 5.5

The eighth, Claude Haiku 4.5, is in beta. If the dropdown includes it, requests for that model must use the deprecated extended thinking along with the `interleaved-thinking-2025-05-14` beta header.